The copy-editing prompt of Anthropic's Clinical Trial Forecast skill, `copyedit_section.md`, gives the copy editor no tools and forbids it to add facts. Claude must carry over from the input every number, trial name, NCT id, dose, timepoint, table and citation, along with each figure reference (the `![…](figures/…)` lines) and its italic caption. Nothing substantive may be removed, and no value or parameter name may change. The editor is allowed to cut repetition, hedging, throat-clearing and meta-commentary, and it is required to reshape the prose.